Greyed-out or missing deltas in an eval tuning summary are deliberate: those movements did not clear noise, so highlighting them would pull attention away from real changes. Only the deltas above noise get a flag. The surrounding layout lists, for every round of work on the Claude-powered app, a single line on what changed, the train and held-out test scores, and guardrail columns shown with baseline ratios. This layout is the per-round table that `/claude-api hillclimb` places in its final report.